**Custom connector**

A custom connector in Claude is an MCP server that someone adds by entering its URL. Either a user or an organization Owner can add it. Anthropic doesn't review it, which sets it apart from a directory connector, published only after Anthropic's approval. Adding a server as a custom connector is also how a developer tests it against the real Claude client and debugs connection failures.